After adding a connector to an already configured privacy setup, a user can refresh the integration status by running `/privacy-legal:cold-start-interview --check-integrations`. The result uses a three-marker scheme: an integration that was not found gets ✗ along with its manual alternative and connection steps, one that is configured but unverified gets ⚪ and a prompt to confirm it in the MCP (Model Context Protocol) settings, and one that passed a test gets ✓. This reporting format belongs to the cold-start-interview skill in the privacy-legal plugin of Anthropic's claude-for-legal repository.